**Q: Isn't `trace.set_tracer_provider()` the only way to tell the Anthropic Python SDK which OpenTelemetry provider to use? My test fixture builds its own provider and I'd like to hand it straight to the client.**

You can hand it over directly. The `Anthropic` client has an `open_telemetry` option, and its `tracer_provider` key names the specific tracer provider (the OpenTelemetry object that creates spans) for that one client. In a fixture that prints spans to the console, it looks like this:

```python
from anthropic import Anthropic
from opentelemetry.sdk.trace import TracerProvider
from opentelemetry.sdk.trace.export import ConsoleSpanExporter, SimpleSpanProcessor

provider = TracerProvider()
provider.add_span_processor(SimpleSpanProcessor(ConsoleSpanExporter()))

client = Anthropic(open_telemetry={"tracer_provider": provider})
```